Ibrahim, an IT administrator, is tallying cloud-run Claude sessions per employee. His script crashes on some entries where the owner is missing entirely, and prints blanks for others where only the email address is gone.

These are two distinct cases in the Compliance API's List remote sessions response (`GET /v1/compliance/apps/sessions/remote`), which lists Cowork sessions in Anthropic-managed cloud environments. The `user` field is the user who owns the session. It is null when an automated agent owns the session, and `agent_id` identifies that agent; at most one of `user` and `agent_id` is set. When the owner is a person who is no longer a member of an organization the key may read, the `user` object is still populated, with `email_address` null.

His script should test `user` for null before reading inside it and allow for a null address. Filtering with `user_ids[]` matches the owning user, so it excludes agent-owned sessions.